**Q: Did CodeRabbit really close its Vercel upgrade in a week?**

Yes, within a week, according to Anthropic's September 23, 2026 article. CodeRabbit's engineering and product leaders wanted to move from a pay-as-you-go Vercel plan to a committed one, and the company funded the upgrade through Claude Marketplace from its recently expanded Anthropic commitment, so the budget was already approved. Blair Pierson, CodeRabbit's Head of Global Partnerships, said: "The value for us is flexibility: backing the tools our engineers trust with a budget we've already approved." Pierson added that CodeRabbit can deliver that same value to its own customers directly on Claude Marketplace.